**Q: I'm new to MCP Apps and my widget's text looks out of place in the Claude chat. What CSS makes the body text use the same font and color as the conversation?**

Point the `body` rule at two of Claude's host style variables, the CSS custom properties that Claude passes to your widget:

```css
body {
  font-family: var(--font-sans, system-ui, sans-serif);
  color: var(--color-text-primary, light-dark(#141413, #faf9f5));
}
```

`--font-sans` sets the typeface and `--color-text-primary` sets the text color. The variables have to be on `:root` first, which `applyHostStyleVariables` from `@modelcontextprotocol/ext-apps` does, or the `useHostStyles` hook in React.

Everything after the first comma in each `var()` is a fallback for when the widget renders outside a host. The font falls back to `system-ui, sans-serif`, and the color falls back to `#141413` in light mode or `#faf9f5` in dark mode.